Shoppers at an online camera store ask a chat assistant whether a lens fits a newly released body. The assistant has a catalog lookup tool, yet since switching to Claude Fable 5.1 at `low` effort it often replies without using it.

At `low` effort, Claude Fable 5.1 is less likely than Claude Fable 5 to call a search or retrieval tool and more likely to answer from memory. The developer has two remedies. One is to change effort mid-conversation, raising it for the compatibility questions while the rest of the chat stays at `low`. The other is a system prompt nudge toward verification:

```text
When a query centers on a name you do not confidently recognize, or recognize from a fast-moving area like AI models and developer tools where the landscape shifts within months, the name itself is the thing to verify: search before answering, and include the name as the user wrote it in at least one query alongside any reformulations. This holds even when you have some background on it — partial background is exactly what makes an out-of-date answer sound authoritative, so familiarity is not a reason to skip the search.
```